**Got one afternoon to get up to speed on thinking blocks in the Claude API. What should be on my list?**

Anthropic's cookbook entry "Work with thinking blocks" gives a ready-made agenda. Thinking blocks are the blocks that carry Claude's reasoning, and the entry covers these skills:

1. Using adaptive thinking.
2. Reading Claude's reasoning and streaming it.
3. Counting the tokens that the reasoning takes.

If your application also uses tools, add a second cookbook entry, "Use thinking with tools." That one handles combining adaptive thinking with one or several tool calls and passing thinking blocks back correctly.